A research nurse notices that an older trial plan has a single line about birth control that addresses only women and gives no timing. She wants the new draft to be more complete.

The clinical-trial-protocol skill in Anthropic's anthropics/healthcare repository tells Claude, in Step 2, to write two separate contraception inclusion criteria. The first covers women of childbearing potential (WOCBP): it defines WOCBP, requires an effective contraception method, names the acceptable methods, and sets the duration, both during the study and for a number of months after. The second requires males whose partner is a WOCBP to use effective contraception for a specified duration. A further criterion requires WOCBP to have a negative pregnancy test within a set number of hours before the first dose, specifying serum or urine. The skill leaves the months and hours as X, to be specified in each protocol.